An agent session that needs a dataset in its sandbox, and that writes results to `/mnt/session/outputs/` for later download, relies on stored files moving in and out of the session. Claude Platform handles this through the Files API working with Managed Agents. Model choice does not restrict the arrangement, because it covers all models. The platforms that offer it are Claude Models on Google Cloud (Anthropic managed), Claude Platform on AWS, and the Claude API. Files mounted into the sandbox as session resources are read-only.